Say a teammate in self-hosted Claude Managed Agents can run a risk detection check on agent sessions but can't choose which agents it covers. That matches the `developer` or `user` role. Such a person also can't dismiss a flagged session, view a check's cost, enable automatic pause of agents, or switch risk detection on or off. Each of those actions requires the `admin` role.